To learn why a Claude Enterprise member has a particular spend limit, check which level it came from. A value of `user` indicates a per-user override, while `seat_tier`, `rbac_group` and `organization` point to inherited limits. The Spend Limits API reports this in the `source` field of the member's effective row. Those four values should not be handled as a closed list: an integration that meets an unrecognized scope type ought to fall through instead of raising an error.